**Do I have to hand-build the issuer, service account, and rule for AWS?**

*First time with Workload Identity Federation on Claude Platform. It sounds like three separate objects to create for my AWS workload. Is there a guided way, and can it be automated later?*

Both options exist. For the guided route, open the Workload identity page in the Claude Console at `platform.claude.com/keys/workload-identity`, click **Connect workload**, and pick the **AWS** tile. The wizard takes you through registering the federation issuer, creating a service account, and creating a federation rule, and it creates those resources for you. If you prefer automation, send the same values to the Admin API. Have your AWS account's STS issuer URL ready, since registering the issuer requires it.